Financial Datasets, a plugin that can be added to Claude from the Claude marketplace, lists five tools for company, market and macro (economy-wide) data:

```
get_company_facts
get_stock_price
get_news
get_interest_rates
get_macro_data
```

Their names point to company facts, stock prices, news, interest rates and macro data respectively. They sit beside the plugin's other tools for financial statements, filings, earnings and ownership.